With the MCP connector, you attach the URL of a Model Context Protocol (MCP) server to an agent in self-hosted Claude Managed Agents. Use it once the host is in `mcp.allowed_hostnames` in the settings file and that change has been applied. The URL that you supply has to use HTTPS. A host that is a loopback address is the one exception to the HTTPS rule.